**Deployment order for Claude Desktop on 3P**

MDM profile and bootstrap server deployments of Claude Desktop on third-party (3P), the standard app plus a managed configuration for third-party inference, should put the configuration on devices before the app. Users who then open Claude for the first time land directly in the third-party deployment. The Enterprise Admin Console follows its own order: administrators save a configuration in the console first, and users then install the app and sign in.